Anthropic's documented information security program protects the data retained from use of Covered Models, which are Claude models designated for additional safeguards, such as Claude Fable 5.2 and Claude Mythos 5.2. Breach notification accompanies that protection. It is given in accordance with two things: the organization's agreements with Anthropic and Anthropic's Data Processing Addendum.